**`mcpPersistentAlwaysAllowEnabled` in Code sessions**

The Claude Desktop on 3P configuration key `mcpPersistentAlwaysAllowEnabled` also covers Code sessions, which are the Claude Code sessions that the app starts. With the value `false`, an MCP tool's approval prompt shows **Allow for this session** where **Always allow** would be, and the approval isn't written to Claude Code's settings files. Allow rules already saved in those files, as well as hooks, go on allowing the tool until someone removes them. One exception exists: for the built-in Microsoft 365 connector's write tools, Claude Desktop then ignores user-saved allow rules, though a hook can still allow those tools.